**Organization `quickstart` example (Anthropic Terraform provider)**

The organization `quickstart` example, found at `examples/organization/quickstart/` in anthropics/terraform-provider-anthropic, is a complete Terraform configuration that creates a workspace with one member. It accepts either of two credentials: an `org:admin` profile or an Admin API key. Among the four Organization examples for the Anthropic Terraform provider, it is the only one whose listed credentials include an Admin API key; the three federated CI examples list only an `org:admin` profile.